The founder of a small design agency has no commitment with Anthropic and holds some promotional credits. He wants to pay Anthropic directly for the Claude usage in a partner's tool, and he asks on what terms that usage would be charged.

Under Anthropic's linked billing, a beta feature that connects a partner's product to a customer's own Claude Platform organization, the usage is billed to that organization under its existing billing terms. A customer can use an existing Anthropic commitment or pay as you go, so his agency can pay as it goes. He should not assume that his credits will cover the charges, because some promotional credits can't be used. The organization must be billed directly by Anthropic, and the partner's product must support linked billing.